**Q: My hand-built request to `/v1/messages` works fine. Now I want to try one experimental Claude feature. Does that need a different URL or a query parameter?**

Neither. On the Claude API you opt in with one extra request header, `anthropic-beta`, placed next to the headers you already send:

```http
POST /v1/messages
Authorization: Bearer YOUR_API_KEY
anthropic-version: 2026-10-21
anthropic-beta: BETA_FEATURE_NAME
content-type: application/json
```

Swap `BETA_FEATURE_NAME` for the real name. Don't guess it: the documentation of each feature gives the exact string, such as `context-management-2025-06-27` for context editing. An invalid name, or a beta that your organization has no access to, produces a `400` error. Beta features are experimental, so they may see breaking changes with notice or be deprecated or removed.